**Q: Our nightly job submits work through the Message Batches API. If I choose the Hosted on Anthropic option in Microsoft Foundry, batches should work there, right?**

They won't. The Message Batches API is unsupported in Claude in Microsoft Foundry as a whole, so neither hosting option (Hosted on Azure or Hosted on Anthropic) provides it. Foundry supports most Claude features, but these are also missing:

- Admin API
- Advisor tool
- Claude Managed Agents
- Compliance API
- Models API

Check your codebase for these too before moving. This group is different from features such as code execution or the Files API, which do depend on hosting and work on Anthropic-hosted deployments. For any other feature, the **Availability** section of its page shows whether Foundry supports it and under which hosting option.